**Identifying in-flight work from a Claude Code Stop hook**

To see what is still running when Claude finishes responding, a hook on Claude Code's `Stop` event gets one record per in-flight task. The kind of work appears in `type` as a readable label (`teammate`, `cloud session`, `MCP task`, `workflow`, `monitor`, `subagent`, and `shell` are examples), and a type Claude Code doesn't recognize shows its raw discriminant. Each record also carries `id`, `status`, and `description`. A description ending up with `… [+N chars]` in it was clipped at the 1000-character cap. These records make up the `background_tasks` array.

```bash
INPUT=$(cat)
echo "$INPUT" | jq -r '.background_tasks[].type'
```